A developer at a chain of fitness clubs runs one membership service for several brands, and each request must carry a fixed label that says which brand it is for. He is tempted to paste the service's access token next to that label.

The label fits, and the token does not. In Claude Desktop on 3P, an entry in `managedMcpServers` (the managed list of MCP servers) has a `headers` object that maps names to values. It is for static routing and tenant headers, and the app sends them only to the server's own origin:

```json
"headers": {
  "X-Tenant": "north-clubs"
}
```

The header name here is his service's own. Credentials must not go in `headers`. The token belongs in the headers helper script, set with `headersHelper`: an absolute path to an executable that prints a JSON object of HTTP headers on stdout, which is merged over the static ones.